The laptop that a climbing gym's part-time developer uses still has the SDK version she installed last season. She now wants the gym's booking agent to keep answering members while a slow waitlist reshuffle runs, and she has already confirmed that the agent's model supports this.

What she is after is async tools in Claude Managed Agents (beta, header `managed-agents-2026-04-01`), which let an agent work and reply while its tool calls are open. Supported models are only part of the setup. She also needs an agent environment, whose ID goes into the session request, and the latest version of the SDK or the CLI. After upgrading the Python SDK, she creates the session:

```python
session = client.beta.sessions.create(
    agent=agent.id,
    environment_id=environment.id,
    async_tools={"type": "enabled"},
)
```

Any predefined agents listed for subagents or workflows need supported models too.